**Keeping the PDF's bytes out of the message**

To question Claude about a PDF without embedding it, open the file in binary mode, upload it, and send a reference ahead of the prompt. Here it is with the Anthropic Python SDK:

```python
client = anthropic.Anthropic()

with open("/path/to/document.pdf", "rb") as f:
    file_upload = client.files.upload(file=("document.pdf", f, "application/pdf"))

content = [
    {"type": "document", "source": {"type": "file", "file_id": file_upload.id}},
    {"type": "text", "text": "List the main recommendations."},
]
message = client.messages.create(
    model="claude-opus-5-6",
    max_tokens=1024,
    messages=[{"role": "user", "content": content}],
)
print(message.content)
```

This is the Files API pattern. It requires a Hosted on Anthropic deployment on Microsoft Foundry, and is unavailable where only base64 is accepted: Amazon Bedrock (bedrock-runtime included) and Google-managed Claude Models on Google Cloud.